Settle events are the only input that a Claude Managed Agents (beta) session accepts in two states: waiting on the client (`stop_reason: requires_action`) and paused at its budget (`budget_reached`). This matters for outcomes, which are rubric-graded tasks. A steering `user.message` sent in either state gets a 400, and so does a chained `user.define_outcome` that would start the next outcome. Async tools make one difference: with them, a steering `user.message` at `requires_action` is usually accepted.